Before announcing the rollout, the Owner of an accounting practice's Claude Team organization wants proof that Microsoft has granted everything needed. She had planned to try a dozen sample requests by hand.

The Microsoft 365 connector's permission check, available on Team and Enterprise plans, is built for that question:

1. Go to **Organization settings > Connectors**.
2. Open the menu in the **Microsoft 365** row and select **See details**. If tabs appear, open **Tools** or **Configuration**.
3. Select **Test permissions**.
4. If a Microsoft sign-in window opens, sign in with a work or school account.

When the result reads **All permissions approved**, the tools listed there have the Microsoft permissions they need from her tenant, the practice's organization in Microsoft Entra.